**Setup note for macOS: which Claude Code editing keys need Option as Meta**

Several Claude Code prompt shortcuts are written with the Alt key. On a Mac, the Option key plays that role, and the shortcuts below work only after the terminal is configured to treat Option as Meta.

**Keys that depend on the setting**

- `Alt+B` steps the cursor back one word.
- `Alt+F` advances to the end of the current word, or to the end of the next word if the cursor is between words.
- `Alt+D` deletes up to the end of the current word, or of the next word if the cursor is between words, and keeps the text for pasting.
- `Alt+Y`, pressed after `Ctrl+Y`, cycles through text deleted earlier.
- `Option+Enter` adds a line break for multiline input.

**What works before the setting is changed**

The requirement covers cycling with `Alt+Y`, not the paste itself. `Ctrl+Y` brings back whatever a word or line deletion shortcut such as `Ctrl+K`, `Ctrl+U` or `Ctrl+W` last removed.

Multiline prompts have alternatives to `Option+Enter`. `Ctrl+J` needs no configuration in any terminal, and `\` followed by `Enter` works in all terminals. `Shift+Enter` is supported natively in iTerm2, WezTerm, Ghostty, Kitty and Warp, as well as in Windows Terminal 1.25 or later. For code blocks and logs, pasting directly into the prompt is enough.